An agronomist who advises a blueberry grower wants to let Claude help with the farm's records. First she asks two questions: does she need her own login to the farm system, and could Claude end up doing more there than she is allowed to do herself?

For agri-mcp.tcit.cl, the connector that lets Claude work inside the cloud farm-management platform AGRI, both have clear answers. An AGRI account is required, so the connector can't be used without one. Its actions run with the permissions of the connected user, which means Claude operates with the rights that the agronomist's user holds. Those actions are also scoped to that user's tenant, her own AGRI environment. When she connects, what Claude can read or change through agri-mcp.tcit.cl follows from her permissions and her tenant.